A data analyst pulling history for an earnings note needs to know how far back to go and which series to plot over time. The required trend charts in the earnings-analysis skill's workflow (earnings-reviewer plugin, Anthropic's financial-services repository) each cover the last 8-12 quarters. There are four.

Quarterly revenue progression is a bar chart that shows the beat or miss versus estimates each quarter and highlights the current quarter. Quarterly EPS (earnings per share) progression is also a bar chart, with beat/miss versus estimates, on both an adjusted and a GAAP basis. Quarterly margin trend is a line chart showing the trajectory of gross margin, EBIT margin and net margin. Key operating metrics is a multi-line chart of whatever is relevant to the company, such as customer count, ARPU (average revenue per user) or units sold. Two to three years of quarterly data supplies all four.